**Q: In Claude for Government, I have one organization open in the organization admin portal. If I expand a different org on the tenant Readiness page and click a button there, which org am I changing?**

The one whose row you expanded. On the Readiness page in the tenant admin portal, a tenant with more than one active organization gets a card listing them, and opening a row loads that organization's complete checklist in place. Its steps match those on the organization Readiness page. Every button inside that expanded checklist applies to the organization in that row, regardless of which organization you currently have in view in the organization admin portal.